Before pointing an agent at a model that shipped after your self-hosted Claude Managed Agents server was released, find out where that server sends its model calls: the Claude API, Amazon Bedrock, Claude Models on Google Cloud (Google managed), Microsoft Foundry, or a model gateway that you run. Each destination has its own procedure for newer models, and some need no change at all. Any edit to a setting must be followed by a restart of the servers. The value that tells you which procedure applies is `inference.provider`.